CloudTrail data events have to be turned on for an Enterprise Frontier Safeguards (EFS) bucket if the owner wants each delete by a role recorded. An event names the role and its source identity, but lifecycle expiry is absent from these events. Expect activity from "Test setup" and later checks as well. They read the bucket's configuration, try the roles (some tries are meant to be refused), and write, read and delete one small object under `verify/` or `safeguards-data/verify/`. The transcripts check writes and deletes one under `transcripts/test-setup/`.